**Exercise with solutions: how much of Claude Managed Agents should you host?**

Claude Managed Agents has two parts that a customer can host. Sandboxes are the containers, VMs or other isolated workspaces in which an agent's tools execute commands and handle files. The service is the API, the agent loop and the storage for agents, sessions and session history.

**Problems**

1. A developer makes no hosting choice. Who runs what?
2. The agent's tools have to run on company machines, and nothing else has to move. Which option fits?
3. The company must hold agents, sessions and session history in its own storage. Which option fits?
4. After the move in problem 3, do scripts built on the SDK need a different API?
5. What does the move in problem 3 cost the team?

**Solutions**

1. The developer gets cloud sandboxes, the default. Anthropic hosts all three layers: sandboxes, service and model.
2. Self-hosted sandboxes. The tools run on your infrastructure while Anthropic continues to run the service.
3. Self-hosted Managed Agents. That storage is part of the service, and this option is the one in which you host the service.
4. No. The service as Anthropic runs it (called the hosted service) and the service as you run it with its own database (called your server) share one API. The SDK and the `ant` CLI work against your server, and the rest of the Managed Agents documentation carries over, except where the two differ.
5. The team takes on operating and securing a server, its database and the sandboxes, and it installs every release itself. Certain features are found only on the hosted service, so the team should check the differences before deciding.